By 3:36 AM, a morning shift at a private pay home care agency had a confirmed replacement, assigned in the electronic medical record with shift notes posted. The original caregiver had canceled by phone at 1:45 AM. In between, a voice agent confirmed which shift was affected, the patient's care requirements were looked up, 23 caregivers were texted, and qualified replacements received AI-powered calls. Anthropic's case study gives this as a real example of Zingage, the agent platform built on Claude.